A regional vice president insists that every meeting brief fit on a single sheet he can read in the taxi. His coordinator has a draft that runs long and has to decide what goes.

The draft is a Sales / Business Development tear sheet from the partner-built S&P Global plugin in anthropics/financial-services on GitHub, and its reference file settles the question. The sections are listed in priority order, and when space is constrained the instruction is to cut from the bottom of the list. The order begins:

1. Company Header
2. Company Overview
3. Strategic Priorities & Management Commentary
4. Financial Snapshot

Key Relationships & Ecosystem, Recent News & Developments and Conversation Starters follow, with Conversation Starters marked "cut first." The coordinator trims upward from the last section, leaving the header, overview, priorities and financial table for the vice president.